`client.beta.agents`, `client.beta.environments`, `client.beta.sessions` and `client.beta.sessions.events` are the Python SDK namespaces behind the four steps of a first Claude Managed Agents session (beta):

1. `client.beta.agents.create` makes the agent, which defines the model, system prompt and tools.
2. `client.beta.environments.create` makes the environment, which defines the sandbox.
3. `client.beta.sessions.create` starts a session, a running agent instance that references both.
4. `client.beta.sessions.events.stream` and `client.beta.sessions.events.send` stream the response and deliver the message.